**I appended "please give progress updates" to the bottom of our long system prompt, and Claude Fable 5.1 still barely narrates. What did I miss?**

Read the rest of that prompt for an instruction pulling the other way. Some earlier models posted updates often while they worked, and teams responded with lines such as "hold all findings for the final response." On Claude Fable 5.1, which already writes fewer updates than Claude Fable 5 during long tool-calling turns, a line like that suppresses narration. Remove those instructions first, and only then add a request for updates if you still want more. Confirm too that `thinking.display` isn't left at its default, `"omitted"`, which returns the progress-update blocks empty.